# Code review: a Python rewind that fails

This Claude Agent SDK (Python) code uses file checkpointing, which restores files Claude edited to their state at a given user message.

```python
options = ClaudeAgentOptions(enable_file_checkpointing=True, permission_mode="acceptEdits")
checkpoint_id = None

async with ClaudeSDKClient(options) as client:
    await client.query("Add doc comments to utils.py")
    async for message in client.receive_response():
        if isinstance(message, UserMessage) and message.uuid:
            checkpoint_id = message.uuid
    await client.rewind_files(checkpoint_id)
```

**No UUIDs arrive.** Without `extra_args={"replay-user-messages": None}`, user messages have no `uuid`, so `checkpoint_id` stays `None`.

**The wrong UUID could be kept.** The loop overwrites the value each time. Keep the first user message UUID; this is part of the pattern that fixes "No file checkpoint found for this message": enable checkpointing on the original session, capture the first UUID, finish the session fully, resume with an empty prompt, and rewind once.

**The rewind comes too late.** Calling it after the loop ends produces "ProcessTransport is not ready for writing", since the connection to the CLI process has closed.

**The resumed session needs the flag too.** Omitting `enable_file_checkpointing=True` there gives "File rewinding is not enabled".

```python
options = ClaudeAgentOptions(
    enable_file_checkpointing=True,
    permission_mode="acceptEdits",
    extra_args={"replay-user-messages": None},
)
checkpoint_id = None
session_id = None

async with ClaudeSDKClient(options) as client:
    await client.query("Add doc comments to utils.py")
    async for message in client.receive_response():
        if isinstance(message, UserMessage) and message.uuid and not checkpoint_id:
            checkpoint_id = message.uuid
        if isinstance(message, ResultMessage):
            session_id = message.session_id

async with ClaudeSDKClient(
    ClaudeAgentOptions(enable_file_checkpointing=True, resume=session_id)
) as client:
    await client.query("")
    async for message in client.receive_response():
        await client.rewind_files(checkpoint_id)
        break
```